**The Add button rejects the key**

On Claude Enterprise, a developer at an architecture firm creates an encryption key in the firm's cloud, enters it, clicks **Add**, and sees the check fail. The key was cloned from a generic template that the firm uses for its drawing archive, with nothing Anthropic-specific on it.

One cause to rule out first is a missing identifier. With customer-managed encryption keys (CMEK), the key must carry the Anthropic organization ID, which ties the key to the organization. A key without the ID fails Anthropic's check at **Add** on Claude Enterprise, or at **Verify** elsewhere.

To correct it, put the organization ID where the key management service (KMS) expects it: a key policy condition, a label, or a tag, depending on the KMS. Claude Platform on AWS is the exception, since its key policy names the AWS account instead.